Noor asks Claude to study a large monorepo and propose a refactor. Claude runs many shell commands as it explores, and she is surprised that she's rarely asked to approve them.

Her Claude Code session is in plan mode, where Claude researches before starting the work. When auto mode is available to the session and the `useAutoModeDuringPlan` setting is on, which is its default, a classifier model reviews planning shell commands in her place. Some critical-path removals are left out of that review.

Two conditions limit this. In an interactive terminal session with bypass permissions available, commands can run with neither the classifier nor a prompt. And from February 16, 2027, permission prompts can replace the classifier's review in some sessions. If Noor would sooner approve commands herself, she can turn `useAutoModeDuringPlan` off; commands outside the built-in read-only set then prompt.